**Questions and answers on network settings in Anthropic Sandbox Runtime (srt)**

*Why was `2001:db8::1:443` rejected from `network.allowedDomains`?*
The string is itself a valid IPv6 address, so srt treats unbracketed multi-colon entries as ambiguous. Write IPv6 literals with RFC 3986-style brackets, as in `[2001:db8::1]:443` or `[::1]`.

*Why does a violation line show a generic reason?*
A `deniedDomains` entry gets custom text in the `<sandbox_violations>` line only if the optional `network.deniedDomainReasons` map has a key equal to the entry's exact string. The text is model-facing and should state the block and the sanctioned alternative, as `{"github.com:22": "SSH pushes to GitHub are blocked; use an https:// remote"}` does.

*Can an SSH user see that reason?*
For port 22 destinations, a client tunneled through a no-auth SOCKS ProxyCommand (BSD `nc -X 5` is one) is sent a pre-key-exchange disconnect whose description is the reason. OpenSSH prints it verbatim, but it truncates and escapes non-ASCII, so such reasons should be under about 400 ASCII characters with the imperative first.

*An allowed hostname returned `403` with `X-Proxy-Error: blocked-by-sandbox-runtime`. What can cause that?*
One cause is the resolved-address check, which drops resolved addresses in a denied set. When none remain, HTTP and CONNECT get that `403` with the reason in the body (and in a CONNECT's status phrase), while SOCKS gets "connection not allowed by ruleset". The violation store logs the address class, e.g. `deny network-outbound host:port (resolved to a loopback address)`, and only the debug log has the address.

*How does a macOS command reach one `localhost` port?*
List it in the macOS-only `network.allowLocalPorts`, e.g. `[5432]`. This allows direct connections without any binding or accepting. The listener runs outside the sandbox, so a local proxy there would carry traffic past the allowlist.